Capital calls, distributions, net asset values (NAVs) and unfunded commitments are the four areas across which an investment professional can examine alternatives exposure in Claude. The connector offering this is Addepar MCP, which is listed on the Claude marketplace and brings a firm's Addepar portfolio data into Claude so that answers rest on that data.